**Q: WebSearch is missing from our Code sessions and I never blocked it. We're on Claude Desktop on 3P with Amazon Bedrock. What's removing it, and how does tool removal work here?**

The app removes it automatically because Amazon Bedrock doesn't support WebSearch. Tools that your provider doesn't support are dropped in addition to whatever you list yourself.

Your own list goes in the `disabledBuiltinTools` key, and Claude Desktop on 3P removes those tools from Code sessions. Two limits apply. A web tool that you remove only outside Code stays available in Code sessions. And a `Read(…)` rule in the list covers Claude's file tools but applies only in part to shell commands, so don't treat it as a complete block on reading a file through the shell.